A financial journalist will cover a company's results the morning they land. She knows the profit-per-share figure will lead every story, and she wants to know which other numbers decide whether the quarter was actually good.

Page 2 of a report from the earnings-preview-single skill answers that with a bulleted list called "Key Metrics Beyond Headline EPS". The skill is part of the S&P Global plugin in Anthropic's GitHub repository anthropics/financial-services. The list has 3-5 items, each a specific metric that will determine if the quarter is good or bad beyond the EPS (earnings per share) number. For every item Claude is told to state three things: what the metric is, what consensus or management expects, and why it matters. The skill asks for specificity and gives this example: "Walmart Connect ad revenue growth (consensus ~30% y/y, 3Q was 33%)".